**What Claude for Financial Advisors Contains**

Anthropic announced in the Claude changelog that Claude for Financial Advisors is available. The product is a plugin, and it combines two kinds of components in one bundle: advisor skills and new connectors. The skills address tasks in an advisor's work, while the connectors link to portfolio platforms, CRMs (customer relationship management systems), and planning tools.

**The skills.** Five areas of advisory work are covered:

1. Meeting prep
2. Portfolio rebalance reviews
3. Estate and tax briefs
4. Post-meeting follow-up
5. Compliance review

Two of the five sit on either side of a meeting, with prep coming before it and follow-up coming after it. The remaining three deal with rebalance reviews for portfolios, briefs on estate and tax matters, and compliance review.

**The connectors.** Anthropic names eight when describing what the plugin connects to: BlackRock, Addepar, Envestnet, iCapital, Orion, Wealthbox, Wealth.com, and Zocks. The announcement introduces these names with the word "including" and lists them together under the three categories of portfolio platforms, CRMs, and planning tools.

Put numerically, the announcement of Claude for Financial Advisors describes one plugin, five skill areas, three categories of connected software, and eight named connectors.